A product manager has a vague idea for an app and wants to see how AI assistance could carry a project from that first loose notion to working software, step by step.

Anthropic's How We Claude Code workshop, in the anthropics/cwc-workshops GitHub repository, walks through that path. It is a three-phase walkthrough of an AI-assisted product development workflow. The work starts from an open-ended idea and turns it into a written spec. The next step is a set of design explorations. The walkthrough ends with a runnable React app whose components are verifiable at runtime, meaning they can be checked while the app is running. The three phases sit in the folders `phase-1-exploration/`, `phase-2-planning/` and `phase-3-verify/`, so the manager can follow them in order. The workshop is a sample that is not maintained.